A workload that needs 1M tokens of context, or up to 128K tokens of output from a synchronous Messages API call, is not tied to one model in the current Claude lineup. The fastest model, Claude Haiku 5.5, has those limits, and so do Claude Sonnet 5.6, Claude Opus 5.6 and Claude Fable 5.2. The 1M number is the context window, and the 128K number is the max output.